**Code Simplifier plugin: what edits does it actually make?**

Four kinds are named in its Claude plugin marketplace listing. The Code Simplifier agent reduces nesting depth, so logic sits inside fewer layers of blocks. It eliminates redundant code. It improves the names of variables and functions. Finally, it replaces nested ternaries, which are conditional expressions placed inside other conditional expressions, with clearer conditional structures, and switch statements are the example given. All four are edits to how the code is written, since the agent is described as preserving all original functionality and behavior while it works.